An internal tools developer connects two servers to Claude Code in her local terminal. Slow jobs on the first are handed off to the server, while the second, an SSE server, never does this. Even the first one only hands off some calls.

The hand-off is an MCP task, a long job that a Model Context Protocol (MCP) server runs itself, which needs Claude Code v2.1.304 or later. Outside the cloud, the server must support tasks, and it must be an HTTP, stdio or claude.ai connector server connected on protocol revision 2026-07-28. SSE isn't among those types, which accounts for her second server.

Other conditions cover the kind of session and where the call comes from. With every condition met, the server still chooses call by call whether to start a task, so mixed behavior from the first server is normal.